A machine that has produced nothing since a recent problem, while other machines kept producing, is treated as down by Anthropic's Claude for Manufacturing plugin. The qualifying problem must fall in the last 7 days and be a stop lasting an hour or more, an older stop that has no end, or an open diagnosis. If the machine has no output rows at all, the window narrows to last night's records. The morning-plant-pulse compute engine, `pulse_compute.py`, lists such a machine on its `down` line.